`techpool` is the skill included in the Techpool plugin for Claude. Its description opens with its job: "Work in a company's Techpool account (field service operations) through the Techpool MCP server." The description also says when to use the skill, namely when the user asks about topics such as field work reports or service reports, timesheets and hours, or technicians.